# Exercise: predict the response from `claude-fable-5-2`

Each item describes a Messages API request sent to Claude Fable 5.2 on the Claude API. Decide whether it is accepted or rejected before you read the answer.

**1. The request sets `tool_choice` to `{type: "any"}`.**
Rejected with a 400 `invalid_request_error`. Forced tool choice, in this form or as `{type: "tool", name: "..."}`, works on Claude Fable 5 but not on Claude Fable 5.2. The token counting endpoint rejects it as well.

**2. The request sets `tool_choice` to `{"type": "none"}`.**
Accepted. This value still serves a turn that must not call tools, and `auto` also remains valid.

**3. The `tools` array has an entry of type `computer_20251124`, with its beta header.**
Rejected with a 400 error. Claude Fable 5 accepts that computer use tool with the header, but Claude Fable 5.2 refuses it on every platform except Amazon Bedrock. Declare the `computer_toolset_20260801` toolset instead.

**4. The advisor tool (beta) pairs a Claude Fable 5.2 executor with a Claude Fable 5.1 advisor.**
Rejected with a 400 error. The executor is the model doing the work, and when it is Claude Fable 5.2, the advisor's `model` must be `claude-fable-5-2` or `claude-mythos-5-2`. Claude Fable 5.1 and Claude Opus 5.5 are advisors that a Claude Opus 5.5 executor accepts, but this executor doesn't.

**5. Turn six removes one tool from `tools` and sends earlier `thinking` blocks back.**
Rejected with a 400 error by default. The prefix check treats each thinking block as valid only against the `system` prompt, `tools` and messages that preceded it, and one of those has changed.

**6. The client retries item 5 with an identical body.**
Rejected again. The mismatch is part of the request body, so a retry doesn't clear it.